The `/math-proof:siege` skill, from the math-proof plugin for Claude Code, tells Claude that "No user will answer you during this session". Claude is instructed never to end its turn to ask how to proceed, never to wait for confirmation and never to stop early because something went wrong. It is to continue until the protocol is finished or one of the skill's rules says to stop. An error, interrupted result or empty reply from a subagent is recorded in `index.md` / `state.md`, and the skill treats one lost worker as normal.